If your application has the model deliver its answer by way of a tool, don't let the code assume that every response includes text once you switch to `claude-opus-5-6`. Make it cope when text is absent. The Claude Opus 5.6 migration checklist for the Messages API calls this handling responses with no text, and it asks for it whichever model you are leaving.